**Q: I'm writing my first Claude skill and I'm stuck on the description line. What does a "specific" one actually look like?**

Anthropic's "The Complete Guide to Building Skills for Claude" (Chapter 3, Planning and design) offers a sample it labels "specific and actionable":

```
description: Analyzes Figma design files and generates developer handoff documentation. Use when user uploads .fig files, asks for "design specs", "component documentation", or "design-to-code handoff".
```

The description is the field in a skill's YAML frontmatter that Claude uses to decide whether to load the skill. This sample does three jobs in two sentences. It says what the skill does (analyze Figma files and produce handoff docs), it names the relevant file type (.fig), and it lists the phrases a user might actually type.